**`tool_choice` quick reference for the Claude Messages API**

`tool_choice` governs whether Claude calls one of the tools in a request.

| Type | Effect |
| --- | --- |
| `auto` | Default. Claude determines whether to call a tool. |
| `none` | Tool calls are prevented. |
| `any` | A call to one of the provided tools is forced. |
| `tool` | A call to the tool you name is forced. |

The two forcing types have limits. Models that don't accept forced calls, Claude Opus 5.6 and Claude Sonnet 5.6 among them, answer `any` and `tool` with a 400 error. Manual extended thinking (`thinking: {"type": "enabled"}`) excludes forcing on every model.